**Questions after upgrading to Claude Code 2.1.69 or 2.1.70**

*Why am I on Sonnet 4.6 when I had been using Sonnet 4.5?*
Claude Code 2.1.69 (March 5, 2026) migrated Sonnet 4.5 users to Sonnet 4.6 automatically. The migration covered the Pro, Max and Team Premium plans.

*Why do the entries in `/resume` look different?*
The same release switched the picker from showing each session's first prompt to showing its most recent one.

*Which languages did voice input gain?*
Speech-to-text added ten in 2.1.69: Czech, Danish, Dutch, Greek, Norwegian, Polish, Russian, Swedish, Turkish and Ukrainian. The total at that release was 20.

*Where did bypass permissions mode go in VS Code?*
Check your effective Claude Code settings, including managed or policy settings. Version 2.1.69 made the permission mode picker hide that mode when `permissions.disableBypassPermissionsMode` is set to `disable`.

*Do organization policy limits reach Team plans?*
Yes. Version 2.1.69 added policy limit fetching, such as remote control restrictions, for Team plan OAuth users, where it had applied only to Enterprise.

*Are `--system-prompt-file` and `--append-system-prompt-file` limited to print mode?*
No. The docs previously said so, and they were clarified with 2.1.69: both flags work in interactive mode.

*What did 2.1.70 change for long-running work?*
Released on March 6, 2026, it made `/rename` take effect while Claude is processing, where the command used to be silently queued. Compaction, the summarizing of a conversation, began keeping images in the summarizer request so that the prompt cache can be reused, which makes compaction faster and cheaper.